A library is cleaning up catalog records with an agent-written program that starts many workers. The developer keeps one connection open and asks what it will show, and why the workers' instructions never appear on it.

In Claude Managed Agents (beta), this is a workflow run, and the connection is the primary stream, `/v1/sessions/{session_id}/events/stream`. It receives:

- `session.thread_created` from each run thread, carrying the run's `workflow_run_id`.
- Each thread's `session.thread_status_running`, `session.thread_status_idle` and `session.thread_status_terminated` events.
- The `workflow_run.*` events of the run itself.
- Tool calls that need the client, which the server cross-posts as it does for any child thread.

The instructions are the exception. A run thread's prompt is an `agent.thread_message_received` event that remains on that thread's own stream, at `/v1/sessions/{session_id}/threads/{thread_id}/stream`.